**An installer landed in the download folder mid-task**

Neither executing that installer nor passing its contents to Claude should happen automatically. A plain CSV picked up from a site is treated alike: someone chooses first whether it enters the conversation. Build the agent so both steps pause for that person's choice. This is how to handle any downloaded file with the browser toolset, which the Python and TypeScript SDKs offer in beta.